The `getUsageDashboard()` example in the Zoom plugin for Claude (repository anthropics/knowledge-work-plugins) loads the current month's Zoom Video SDK usage with `calculateMonthlyUsage(year, month)`. It reports the period, total sessions, total participant-minutes (every participant's session time added together) and a cost from `estimateMonthlyCost()`, whose pricing tiers are examples to be checked against current Zoom pricing. It also passes the minutes to `projectMonthlyUsage()` and reports projected minutes, projected cost and daily average.

```javascript
const usage = await calculateMonthlyUsage(year, month);

const projection = projectMonthlyUsage(
  usage.totalParticipantMinutes,
  dayOfMonth,
  daysInMonth
);
```